`has_more` is the field that shows whether a Claude Enterprise custom role has further permissions to fetch from `GET /v1/organizations/rbac_roles/{rbac_role_id}/permissions`. It appears with `data` and `next_page` in the Admin API's list responses for both roles and permissions. The row count in `data` is no substitute for it. Rows for features that are not enabled for the organization are omitted, which means a page can hold fewer rows than `limit` while `has_more` is `true`. A final page looks like this at the end of the response: `"has_more": false, "next_page": null`.